**Q: Two rules seem to describe us. We're on Claude Platform, and we also provide Enterprise Frontier Safeguards to our own customers. Which one decides what a CMEK attachment enables?**

The Enterprise Frontier Safeguards rule does. The first case that fits your organization applies, and offering Enterprise Frontier Safeguards to customers comes before the platform-based cases.

That case covers the organization that carries your customers' traffic. Attaching a customer-managed encryption key (CMEK) doesn't turn on Access Transparency, Anthropic's record of its personnel viewing your covered content, across that whole organization. Access Transparency turns on there one workspace at a time, so don't treat a single key attachment as organization-wide coverage.